**Why a repository's sandbox write paths may be ignored in Claude Code**

Writable paths declared in a repository's settings can drop out when a stricter setting is in effect. Managed settings or `--settings` can cause this through certain keys or through a read deny, a `denyRead` entry for example. So can `permissions.blockReadsOutsideWorkingDirectories` if it covers sandboxed commands, and that setting also discards the paths from the repository's `Edit(...)` rules. Normally, Claude Code combines the `sandbox.filesystem.allowWrite` lists from the settings files the session loads and includes paths from the `Edit(...)` allow rules that apply to the sandbox.